Priya maintains an onboarding script for a team that builds a real-estate listing assistant on the Claude API. The script should adjust each developer's saved settings for the `ant` CLI, the command-line tool for Claude Platform. She has been guessing at setting names such as `workspace` or `url` and wants to know which ones she can actually write.

The CLI keeps these settings in a profile, the name under which a sign-in is stored, and `ant profile set` edits them. It has six writable keys:

- `workspace_id`
- `base_url`
- `organization_id`
- `scope`
- `client_id`
- `console_url`

Her script passes the exact key, the value and the profile name:

```bash
ant profile set workspace_id wrkspc_01... --profile work
```

When the script changes `workspace_id`, each developer still has to run `ant auth login` under that profile to get a token for the new workspace.